Model support for async tools in Claude Managed Agents (beta), which let an agent work while its tool calls run, is limited to select models: `claude-fable-5-2`, `claude-mythos-5-2`, `claude-fable-5-1`, `claude-mythos-5-1`, `claude-fable-5`, `claude-mythos-5`, `claude-opus-5-6`, `claude-opus-5-5`, `claude-opus-5`, `claude-opus-4-8`, `claude-sonnet-5-6`, `claude-sonnet-5-5`, `claude-sonnet-5` and `claude-haiku-5-5`. One platform has a shorter list. Claude Platform on AWS does not list the Claude Mythos models for this feature.